**Q: `connector_tool` vs `connector_scope` rows in `anthropic_beta_rbac_role_permissions`: which actions go with which?**

Each has its own vocabulary. This data source of the Anthropic Terraform provider (`anthropics/anthropic`, public beta) lists an RBAC role's permissions, and each item's `action` depends on the kind of resource it applies to.

A `connector_tool` grant applies to a tool of a connector and carries a tool-access action, which is either `use` or `always_allow`.

A `connector_scope` grant names an OAuth scope and carries the scope action, `grant`. That action means the role may receive the named OAuth scope when tokens are minted for the connector.